The Objection Handling section of the battlecard in the competitive-brief skill of Anthropic's marketing plugin is a two-column table matching what a prospect says with a template reply. The battlecard is a one-page reference for sales and marketing teams, and the table has three rows:

| If the prospect says... | Respond with... |
|---|---|
| "[Competitor] does X too" | "Here is how our approach differs..." |
| "[Competitor] is cheaper" | "Here is what that price difference gets you..." |
| "I've heard good things about [Competitor]" | "They are strong at X. Where we differ is..." |